Succeeded, errored, canceled and expired are the four outcomes that an item in a Claude message batch result stream can have, and every item has one of them. A C# program that sorts results by outcome therefore needs four categories. The Anthropic C# SDK puts a matching check for each on `item.Result`, named `TryPickSucceeded`, `TryPickErrored`, `TryPickCanceled` and `TryPickExpired`.

```csharp
await foreach (var item in client.Messages.Batches.ResultsStreaming(batch.ID))
{
    if (item.Result.TryPickErrored(out var failed))
    {
        Console.WriteLine($"{item.CustomID}: errored");
    }
}
```